**Decision guide: which field tells you what a Claude Compliance API activity was about?**

Activities returned by `GET /v1/compliance/activities` share fields such as `actor`, `id`, `created_at` and `organization_id`, but the subject of the event is identified differently from one type to the next. Pick the field by the question being asked.

**Which invite was turned down or withdrawn?** Look for `org_user_invite_rejected` when an organization user invite was rejected and `org_user_invite_deleted` when one was deleted. Both point to the invite through `invite_id`, its tagged ID. The field is optional and can be null.

**Who got an invite again, and on what terms?** Use `org_user_invite_re_sent`. It identifies the recipient by address in `invited_email`. `invited_role` gives the role and `invited_seat_tier` the seat tier that the invited user will receive on joining. All three are optional.

**Which review request did a member file about a warning?** Use `org_warning_appeal_submitted`, recorded when a member sent Anthropic a request to review a usage policy warning. The request's tagged ID is in `warning_appeal_id` and looks like "wapl_01HX...".

**When was "Let Claude work across apps" switched off?** Here the subject is an organization setting, and the type names it. `org_work_across_apps_disabled`, returned as an OrgWorkAcrossAppsDisabled object, records that the setting was turned off. Its counterpart for turning the setting on is `org_work_across_apps_enabled`.

Any of these types can be passed in the `activity_types[]` query parameter to narrow the feed, as long as the request does not also use `exclude_activity_types[]`.